**Letting installed plugin copies detect an update**

Copies of a Claude directory plugin that people have already installed need a signal that a newer release is available. When the developer has declared a version number for the plugin, that number is the signal, so it should go up each time a release is pushed to the tracked branch or tag. The value to raise is `version`, set in the plugin's `plugin.json` file.